"When should I switch summarizing on?" asks the author of a Python helper for game modders, whose chats fill up with pasted scripts. Her draft estimates the history size and enables a special mode past a threshold.

No such logic is required with compaction, the Claude API beta feature that summarizes earlier context server-side. Send the same settings on every turn through the beta namespace; with no trigger value set, it fires automatically at the default of 150K input tokens.

```python
def chat(user_message: str) -> str:
    messages.append({"role": "user", "content": user_message})
    response = client.beta.messages.create(
        betas=["compact-2026-01-12"],
        model="claude-opus-5-6",
        max_tokens=16000,
        messages=messages,
        context_management={"edits": [{"type": "compact_20260112"}]},
    )
    messages.append({"role": "assistant", "content": response.content})
    return next(block.text for block in response.content if block.type == "text")
```

Appending the full `response.content` preserves the returned `compaction` block. Supported models are Fable / Mythos 5/5.1/5.2, Opus 4.6+ and Sonnet 4.6+.